An in-house legal team wants Claude in Slack to use its contract tools, but the general counsel doesn't want those connections usable from the engineering channel next door. Her first idea is to keep Claude away from legal work altogether.

Claude Tag, in beta on the Team and Enterprise plans, offers a narrower option: add the connections at the private channel level. Access set at the workspace level applies to every public channel in the Slack workspace, whereas a private channel holds extra credentials or repositories on top of what the workspace already grants. That keeps sensitive connections to a smaller group. A channel set up for legal work keeps its tools and memory separate from an engineering channel. Only a Primary Owner or Owner can set this up; the Admin role can't.